# How to create a session and exchange events with the Anthropic Go SDK

Session methods in anthropic-sdk-go are beta and live under `client.Beta.Sessions`. In the snippets below, each params variable has the type named in its step.

1. **Create the session.** `New` takes `anthropic.BetaSessionNewParams`, sends POST /v1/sessions and returns `*anthropic.BetaManagedAgentsSession`.

```go
session, err := client.Beta.Sessions.New(ctx, newParams)
```

2. **Send events to it.** `Events.Send` takes the session ID and `anthropic.BetaSessionEventSendParams`. The request is POST /v1/sessions/{session_id}/events, and the result is `*anthropic.BetaManagedAgentsSendSessionEvents`.

```go
sent, err := client.Beta.Sessions.Events.Send(ctx, sessionID, sendParams)
```

3. **Read events as a stream or as a page.** `Events.StreamEvents`, given `anthropic.BetaSessionEventStreamParams`, opens GET /v1/sessions/{session_id}/events/stream. Assign it to one variable, because it returns just `*ssestream.Stream[anthropic.BetaManagedAgentsStreamSessionEventsUnion]` without an `error` beside it. `Events.List`, given `anthropic.BetaSessionEventListParams`, sends GET /v1/sessions/{session_id}/events and returns `*pagination.PageCursor[anthropic.BetaManagedAgentsSessionEventUnion]` plus an `error`.

```go
stream := client.Beta.Sessions.Events.StreamEvents(ctx, sessionID, streamParams)
page, err := client.Beta.Sessions.Events.List(ctx, sessionID, listParams)
```

4. **Fetch or change the session.** `Get` (`anthropic.BetaSessionGetParams`) sends GET and `Update` (`anthropic.BetaSessionUpdateParams`) sends POST, both to /v1/sessions/{session_id}. Like `New`, each returns `*anthropic.BetaManagedAgentsSession`.

5. **Archive or delete it.** These are two methods. `Archive` (`anthropic.BetaSessionArchiveParams`) posts to /v1/sessions/{session_id}/archive and returns the session type again. `Delete` (`anthropic.BetaSessionDeleteParams`) sends DELETE /v1/sessions/{session_id} and returns `*anthropic.BetaManagedAgentsDeletedSession`.

```go
archived, err := client.Beta.Sessions.Archive(ctx, sessionID, archiveParams)
```